One execution of a deployment on the Claude API is captured in a record that persists and is append-only. A developer who calls the beta Run Deployment Now endpoint, `POST /v1/deployments/{deployment_id}/run`, receives such a record as the response. It describes that single execution and is named `BetaManagedAgentsDeploymentRun` in the Claude API's types.